A developer building a video-game launcher tester wants to replay last night's failed run. He looks for somewhere on Anthropic's side to download the screen captures and keystrokes.

He will find them only if his own system kept them. Computer use is a client-side tool, meaning that his application executes Claude's requested actions. All screenshots, mouse actions, keyboard inputs and files involved in a session are captured and stored in his environment, not by Anthropic. A replay feature therefore builds on his own storage and logs.

Anthropic does process the screenshot images and action requests in real time as part of each API call, and retention of those requests is governed by the API and data retention policy. Since the application controls where and how the data is stored, computer use is eligible for zero data retention (ZDR), with restrictions applying to Covered Models.